Holding a file's string ID lets Java code act on that one file in the Claude Files API: fetch its metadata with `retrieveMetadata(String fileId)`, download it with `download(String fileId)`, or remove it with `delete(String fileId)`. Seeing which files exist takes no ID and is done with `list()`. All four are called on `client.files()`, which works without a beta header in Anthropic Java SDK 2.56.0 or later.

```java
FileMetadata meta = client.files().upload(
    FileUploadParams.builder().file(Paths.get("/path/to/doc.pdf")).build());
client.files().retrieveMetadata(meta.id());
client.files().delete(meta.id());
```